The season-keywords skill, part of the Seasonal Planner for Etsy plugin in the Claude marketplace, finds Etsy keywords for a holiday or season that fit a given product. It is used for occasions such as Christmas, Valentine's Day, Mother's Day and Halloween. The skill also provides estimated searches, on one condition: they are shown when the user is signed in.